**What is "Switch to policy view" for?**

*First time touching KMS. I opened the key we use with Claude and see a "Switch to policy view" button. Do I click it to paste in my updated policy?*

Yes, click it when it's shown. To replace the policy on an existing AWS KMS key used for Anthropic's customer-managed encryption key (CMEK) feature, start in the AWS KMS console at https://console.aws.amazon.com/kms:

1. Open the key and click the **Key policy** tab.
2. Click **Switch to policy view** if it appears; otherwise skip this step.
3. Click **Edit**.
4. Replace the JSON with your key policy.
5. Click **Save changes**.

This is how you apply a change such as limiting the key to specific Claude workspaces.